**Code review: a script that calls the Claude API's Get Workspace Member endpoint**

A pull request adds a shell script that fetches one Workspace member through Get Workspace Member, one of the Claude API's beta organization endpoints. The submitted version reads:

```bash
curl https://api.anthropic.com/v1/organizations/workspaces/$USER_ID/members/$WORKSPACE_ID \
    -H 'Authorization: Bearer $ANTHROPIC_API_KEY'
```

*Comment 1: the IDs are swapped.* Get Workspace Member takes two string path parameters. `workspace_id`, the ID of the Workspace, follows `/workspaces/`, and `user_id`, the ID of the User, follows `/members/`. The script has them the other way round. Anthropic's example values help when reading an expanded URL: the Workspace ID `wrkspc_01AbCdEfGhJkLmNpQrStUvWx` starts with `wrkspc_`, and the user ID `user_01WxYzAbCdEfGhJkMnPqRsTu` starts with `user_`.

*Comment 2: the key is never expanded.* Sending the API key as a bearer token in the `Authorization` header matches Anthropic's example call. The quoting is the mistake. Inside single quotes the shell leaves `$ANTHROPIC_API_KEY` as literal text, so this header needs double quotes.

*Comment 3: the version header is absent.* This does not block the merge, since `anthropic-version` is an optional string header on this endpoint. The reviewer suggests adding it with the value `2026-10-21` so that the script matches the reference example.

The corrected script is:

```bash
curl https://api.anthropic.com/v1/organizations/workspaces/$WORKSPACE_ID/members/$USER_ID \
    -H 'anthropic-version: 2026-10-21' \
    -H "Authorization: Bearer $ANTHROPIC_API_KEY"
```